For a sailing club's planning assistant, a volunteer is writing a TypeScript tool that reports current weather, and he wants the temperature declared as a number and the conditions as a string. The tool-design reference in the `build-mcp-server` skill (plugin `mcp-server-dev`, repository anthropics/claude-plugins-official) shows this case for an MCP server. An `outputSchema` of Zod fields goes next to `inputSchema` in `server.registerTool(...)`, and the handler returns the data twice:

```typescript
server.registerTool("get_weather", {
  description: "Get current weather",
  inputSchema: { city: z.string() },
  outputSchema: { temp: z.number(), conditions: z.string() },
}, async ({ city }) => {
  const data = await fetchWeather(city);
  return {
    content: [{ type: "text", text: JSON.stringify(data) }],  // backward compat
    structuredContent: data,                                    // typed output
  };
});
```

The `structuredContent` field holds the typed output that clients can validate. The `content` array holds the same data as JSON text, which the reference says always to include because some hosts do not read `structuredContent` yet.